`$schema` and `metadata` are two keys in a Claude Code plugin's `plugin.json` manifest that serve the author rather than Claude Code. `$schema` is a string holding a JSON Schema URL that gives an editor autocomplete; Claude Code ignores it at load time. `metadata` is a free-form object for the author's own data, and Claude Code doesn't read it.

```json
{
  "name": "deploy-tools",
  "metadata": { "catalogId": "cat-123" }
}
```